**Q: Users are complaining, but mean latency looks normal and our availability number is green. How can both miss a real problem?**

The `incident-investigate` checklist in Anthropic's claude-tag-oncall plugin covers both blind spots. Averages hide tails: mean latency barely moves when 2% of requests take 30 s. Look at p99 (the 99th percentile), at max, and at the count of requests over an absolute bound such as 5 s.

As for availability, many such ratios count only 5xx responses. Timeouts surfaced as 499/504 at a proxy, 4xx responses from auth or quota failures, and requests that never arrived are invisible to them. Ask what the ratio's numerator and denominator literally count.